"Concept → primary visual model" is a table in the math reference of Anthropic's `k12-lesson-differentiation` skill, and its last three rows cover proportional, algebraic and geometric content. Proportional relationships and linear functions are paired with a table of values or a coordinate graph. Algebraic structure and equation reasoning are paired with an equation balance model or variable representation. Geometric relationships are paired with a labeled diagram with annotated parts. The table guides the choice of a visual organizer as a scaffold for below-level students under rule R4.